**How an MCP server learns a Claude Code session's extra directories**

A session's additional working directories, and changes to that set, were exposed over MCP starting July 7, 2026, in Claude Code version 2.1.203. When the set changes, the notification sent is `notifications/roots/list_changed`. The directories themselves were added to the MCP method `roots/list`.